**What should I look at before touching the advisor setting?**

*I'm new to this. I need a different model for my agent's advisor and I'm nervous about wiping other configuration.*

Retrieve the agent and read the type of its `multiagent` block. In Claude Managed Agents (beta), that type decides whether a partial block is safe when you change the advisor, which is the second model your agent consults.

If the type is `multiagent_20261001`, send just two things: the block's `type` and its `advisor` setting. The agent keeps the block's other settings. If the type is `coordinator`, a partial block does cause the loss you're worried about, since each omitted setting takes its default, so send the whole block. In both cases, the new advisor must form a valid pair with the agent's model or the API returns a 400 error.